**A deploy script that lost its logins**

Marek's deploy script copies a build to a server over SSH and then calls his cloud provider. After he updated Claude Code, the script still worked in his own terminal but failed to authenticate when Claude ran it in the sandbox.

The cause was a new default in Claude Code 2.1.341 (December 9, 2026). That release changed sandboxed commands so that they no longer read saved SSH, cloud and similar logins by default.

Two settings restore access:

- `sandbox.filesystem.allowRead` allows one login.
- `sandbox.credentials.preset` set to `"none"` allows all of them.

If the script needs only his SSH login, Marek can allow that one with `sandbox.filesystem.allowRead`, and the others stay hidden. Claude Desktop was treated differently: the same release paused the hiding there, with some exceptions.